`onChatMsgDeleteNotification` is the Zoom Meeting SDK callback that is called when a chat message is deleted. Its parameters are `const zchar_t* msgID` and `SDKChatMessageDeleteType deleteBy`. The Windows example in the Zoom plugin for Claude handles three values of `deleteBy`, for deletion by the sender, by the host and by DLP policy:

```cpp
switch (deleteBy) {
    case SDKChatMessageDeleteType_By_Self:
        std::cout << "  (deleted by sender)" << std::endl;
        break;
    case SDKChatMessageDeleteType_By_Host:
        std::cout << "  (deleted by host)" << std::endl;
        break;
    case SDKChatMessageDeleteType_By_DLP:
        std::cout << "  (deleted by DLP policy)" << std::endl;
        break;
}
```